A company making a journaling app keeps a list of every third-party dependency and the terms under which it is distributed. A developer has just added the Swift code that lets the iOS 27 app call Claude through Apple's session API, and the list needs a new row.

The dependency is Claude for Foundation Models (`ClaudeForFoundationModels`), the beta Swift package that makes Claude a server-side language model in Apple's Foundation Models framework. Its license is Apache 2.0. The entry in `Package.swift` that the row describes looks like this:

```swift
dependencies: [
  .package(url: "https://github.com/anthropics/ClaudeForFoundationModels.git", from: "0.1.0")
]
```

The Apache 2.0 license covers the package. Calls to Claude are a separate matter: usage is billed to the company's Anthropic account at standard API pricing, which requires an available credit balance or an active billing method.